**Q: I'm new to Zoom apps. What's the basic difference between immersive mode and camera mode in the Layers API?**

The difference is scope. The camera mode example in the zoom-apps-sdk skill of the partner-built Zoom plugin (in Anthropic's knowledge-work-plugins repository on GitHub) draws the line this way: immersive mode controls the entire meeting view, while camera mode affects only the camera feed of the user running the app.

In practice, a camera mode app overlays its content on one person's video, such as a branded frame or a name tag. The rest of the meeting view is outside its reach. You start it with:

```javascript
await zoomSdk.runRenderingContext({ view: 'camera' });
```

If your idea involves the whole meeting view, it belongs in immersive mode.